An employee writing up their own review period is asked to list their top 3-5 accomplishments and, for each one, give the situation, what they contributed and the measurable result. Prior goals go into a table with a status of Met, Exceeded or Missed and the evidence for it. Growth Areas, Challenges, specific and measurable Goals for Next Period, and Feedback for Manager follow. Together with Key Accomplishments and Goals Review, those make six sections, the layout of the self-assessment template in the `performance-review` skill of Anthropic's human-resources plugin.